A job-posting rewriter on the Claude API has been through several hillclimb rounds, in which a session proposes a change and the eval scores it. The developer suggests that this session skim the transcripts, pick some telling excerpts and hand-write an HTML overview for the team.

Claude Platform's hillclimb workflow rules that approach out. The session that proposes changes reads no transcripts itself, so an extra results page (a static HTML page beyond `report.html`) is built with a script, which computes every number from the run's files. Excerpts are limited too: the page may quote transcript lines only where `change.md`, the change note for a round, already quotes them. Other transcript content is reached through links. The script must not embed held-out test-split content either, since the session reads whatever is embedded when it opens the page to check it.